While proofreading a draft, a site coordinator notices that the overview diagram puts the second visit at Day 28, but the table of visit procedures says Day 30. He asks whether a summary drawing is allowed to be approximate.

The NIH/FDA clinical trial protocol template, included in the clinical-trial-protocol skill of Anthropic's `anthropics/healthcare` repository, says the two should match. The time points indicated in Section 1.2, Schema (the snapshot diagram of the study design) should correspond to the time points in Section 1.3, Schedule of Activities (the listing of procedures at each visit). The template's own illustration reads "Visit 1, Day 0; Visit 2, Day 30 ± 7", which includes the allowable window along with the day.

The coordinator confirms the intended day with the investigator, then goes through both places visit by visit until each time point is the same.